# Which Claude models can read which thinking blocks

A thinking block holds Claude's reasoning from one turn. With preserved thinking, a Claude model can build on blocks you send back, but it reads only some other models' blocks. The models with preserved thinking are Claude Fable 5.2, Mythos 5.2, Fable 5.1, Mythos 5.1, Opus 5.6, Opus 5.5, Sonnet 5.6, Sonnet 5.5 and Haiku 5.5. The rules below name readers within that group, and they hold identically on every platform.

**Fable and Mythos.** Blocks from Fable 5.2 or Mythos 5.2 have three readers: those two models and Opus 5.6. Blocks from Fable 5.1, Mythos 5.1, Fable 5 or Mythos 5 have four: Fable 5.2, Mythos 5.2, Fable 5.1 and Mythos 5.1.

**Opus.** Reasoning produced by Opus 5.6 is usable by Opus 5.6 alone. Opus 5.5 and Opus 5 blocks travel further, to Fable 5.2, Mythos 5.2, Fable 5.1, Mythos 5.1, Opus 5.6, Opus 5.5 and Sonnet 5.6. Sonnet 5.5 and Haiku 5.5 can't read them.

**Sonnet.** Sonnet 5.6 blocks reach only Sonnet 5.6 and Opus 5.6. Sonnet 5.5 blocks reach Fable 5.2, Mythos 5.2, Opus 5.6, Opus 5.5, Sonnet 5.6 and Sonnet 5.5, and they miss Fable 5.1, Mythos 5.1 and Haiku 5.5.

**Haiku.** All of these models except Fable 5.1 and Mythos 5.1 read Haiku 5.5 blocks. In the other direction, Haiku 5.5 reads nothing from the Fable models, the Mythos models, Opus 5.6, Opus 5.5, Opus 5, Sonnet 5.6 or Sonnet 5.5.

Readability is directional: Opus 5.6 reads Sonnet 5.6's thinking, while Sonnet 5.6 can't read Opus 5.6's. When a history contains blocks from several models, look up each producing model separately against the destination.